Before calling a Python MCP server finished, a developer following Anthropic's mcp-builder skill reviews it from six angles. These are strategic design, implementation quality, tool configuration, advanced features where they apply, code quality and testing. Each angle is a headed list of checkbox items. Together the lists make up the Quality Checklist that closes `skills/mcp-builder/reference/python_mcp_server.md`, the Python MCP Server Implementation Guide in the anthropics/skills GitHub repository.